`vouch-judge` compares two candidates under a named judging criterion and returns a winner verdict. It ships with Vouch, a plugin in the Claude plugin marketplace. The kinds of candidate that its listing names include prompts, SKILL.md files, subagent definitions, settings/MCP configs, hooks and `pipeline.md` files, which describe the stages of a vouch pipeline.